**How do I push an updated build of our company's Claude plugin through the API?**

*We're a Claude Enterprise org and I changed a few skills. I don't want to create a whole new plugin, I just want to ship the update.*

Use Create Plugin Version in the Claude Plugins API, which adds a version to an organization-owned Plugin from the files you upload. Send a `POST` to `/v1/organizations/plugins/{plugin_id}/versions`, where `plugin_id` is the existing Plugin's ID and begins with `plugin_`:

```bash
curl https://api.anthropic.com/v1/organizations/plugins/$PLUGIN_ID/versions \
    -H 'Content-Type: multipart/form-data' \
    -H 'anthropic-version: 2026-10-21' \
    -H "Authorization: Bearer $ANTHROPIC_API_KEY" \
    -F 'files[]=@/path/to/file'
```

The credential has to be an Admin API key with the `write:plugins` scope, and the Plugin must sit in a `manual` marketplace, because a Plugin synchronized from a repository gets its versions from that repository.